The honesty requirement in the daily-production-report skill, part of Anthropic's Claude for Manufacturing plugin, tells Claude to state what a reschedule proposal did not check. A move traced through due dates but not through tooling availability, operator certification or material on hand is a partial check, and the proposal says so. Listing what was and was not checked lets a scheduler accept or reject the move without rebuilding the analysis. The skill's reference file says a bare proposal will instead be either over-trusted or ignored.